Data residency is the feature of a Claude Console organization that sets two locations: where inference runs and where data is stored. A Claude Console organization is the kind used for building with the Claude API. How long Anthropic keeps data, including zero data retention, is a separate topic that goes by the name API and data retention.